Files from the first part of a turn can disappear when a Claude API turn that uses the code execution tool pauses and is then resumed. The loss happens if the follow-up request starts in a fresh container instead of the one used so far. To prevent it after a `pause_turn` stop reason, check whether the paused response has a `container`, and if so, include that container's ID in the next request.